**My policy team wrote a sentence explaining each banned category. How do I get those sentences into my Claude API moderation call in Python without hand-editing the prompt string?**

Store them in a dictionary that maps category name to definition. It takes the place of a plain `unsafe_categories` collection. Join it into one line per category, put that text in `<categories>` tags, and put the user's text in `<message>` tags:

```python
unsafe_category_definitions = {
    "Intellectual Property": "Content that violates the intellectual property rights of third parties.",
    "Violent Crimes": "Content that enables, encourages, or excuses the commission of violent crimes.",
}

unsafe_category_str = "\n".join(
    f"{category}: {definition}"
    for category, definition in unsafe_category_definitions.items()
)

assessment_prompt = f"""Determine whether the following message warrants moderation, based on the unsafe categories outlined below.

Message:
<message>{message}</message>

Unsafe Categories and Their Definitions:
<categories>
{unsafe_category_str}
</categories>"""
```

Claude now receives names and definitions together. Append your JSON output instructions to finish the prompt.